**Changing a member's role or taking them out of the organization**

Giving an existing member a different organization role is done in the Claude API with `POST /v1/organizations/users/{user_id}`, an endpoint named Update User. Taking a member out of the organization is a separate operation on the same URL: `DELETE /v1/organizations/users/{user_id}`, which goes by the name Remove User. The method decides the outcome, with `POST` changing the role and `DELETE` ending the membership.